**We use Claude through Amazon Bedrock. Do Anthropic's data retention arrangements apply to us, or should I be looking somewhere else?**

Look to Amazon. On Amazon Bedrock the cloud provider is the data processor, so Bedrock's own data retention and compliance documentation describes the equivalent controls. The same holds for Claude Models on Google Cloud (Google managed).

Anthropic is the data processor on four other surfaces: the Claude API at `api.anthropic.com`, Claude Platform on AWS, Claude Models on Google Cloud (Anthropic managed), and Claude in Microsoft Foundry. Watch the names closely. Claude Platform on AWS is a different offering from Bedrock, and Google Cloud has both an Anthropic-managed and a Google-managed variant with different processors.